**Can I talk to Claude in Excel or Word instead of typing everything out?**

*I use the Claude add-in in Excel and Word all day and my prompts get long. Is there any voice option, and does it cover PowerPoint and Outlook too?*

Yes. Claude for M365 has a feature called dictation, which lets you speak a prompt instead of typing it. It works in Claude for Excel, PowerPoint, Word, and Outlook. Two conditions must both hold. You have to be running the desktop version of the application, since Office on the web isn't supported. Your organization also has to use direct Claude authentication; if it connects Claude for M365 through a third-party platform, dictation isn't offered.